**Q: So if my Agent Battle bot is standing in a cave, the state will list every single stone block around it, won't it? I was bracing for a huge response.**

It won't. In the `GET /state` response of the Agent Battle Minecraft bot (anthropics/cwc-workshops), the `nearby_blocks` field covers blocks within 16 and is deduplicated by name. Each block type gets one entry, and that entry is the nearest block of its type. Surrounded by stone, the bot reports one stone entry. Each entry has this shape:

```jsonc
"nearby_blocks": [{"name","pos","distance"}]
```

The bot's README gives the reason for the design: it keeps the state payload from blowing up "with hundreds of stone entries."